Keyless authentication for `ant apply` (the `ant` CLI's Claude API resource command) in GitHub Actions begins with fetching an OIDC token, which requires `id-token: write`. The token is written to the path in `ANTHROPIC_IDENTITY_TOKEN_FILE`, such as `/tmp/gha-jwt`. The job also sets `ANTHROPIC_FEDERATION_RULE_ID`, `ANTHROPIC_ORGANIZATION_ID` and `ANTHROPIC_SERVICE_ACCOUNT_ID`, for an identity reaching the lockfile's organization and workspace. This mechanism, recommended over a stored API key, is Workload Identity Federation.

```bash
curl -fsS -H "Authorization: Bearer $ACTIONS_ID_TOKEN_REQUEST_TOKEN" \
  "$ACTIONS_ID_TOKEN_REQUEST_URL&audience=https://api.anthropic.com" \
  | jq -r .value > "$ANTHROPIC_IDENTITY_TOKEN_FILE"
```